**Q: I'm a shift supervisor, not an IT person. Will the setup questions in Claude for Manufacturing go over my head?**

They are written for someone in your position. The Claude for Manufacturing plugin's `onboarding` skill runs a configuration interview aimed at a quality manager, a supervisor, an estimator or a plant manager, and explicitly not at an IT admin. The skill instructs Claude to ask in the language of those roles and to put one question at a time. When you don't know something, saying "I'd have to ask" is enough, because the skill tells Claude to accept that as a complete answer.